An architecture firm on Claude Enterprise is offboarding the employee who set up its network automation. The checklist says to close her account, and everyone assumes the key she created stops working too.

That assumption is wrong. An Enterprise Admin API key with the `write:ip_allowlist` scope keeps working after its creator changes role or leaves, so it has to be deleted once it is no longer used.

The key matters because of what a write can do on the Admin API's IP allowlist endpoints (beta, header `admin-ip-allowlist-2026-10-22`). A write replaces the organization's whole list of permitted ranges. Whoever holds a credential that can replace the list can widen it until every IPv4 address is admitted. They can also narrow it so that every system the allowlist covers is blocked except their own. In a Claude Console organization, that includes production API traffic.